`outputConfig()` in the Claude Java SDK derives a JSON schema from the class it receives, as in `.outputConfig(ContactInfo.class)`, and the SDK validates that schema locally. The schema is what structured outputs use to shape Claude's JSON response. Java handles it differently from the TypeScript, C#, Go and PHP helpers, which transform the schema. The Java SDK does not transform it; its local validation rejects constraints that the API does not support.